A wall display at a robotics club federation shows which remote Claude sessions are busy right now. To build it, a developer fetches every session each few minutes and compares the result with the previous fetch. The comparison code has become the slowest part of the tool.

The Compliance API can do this filtering itself. As of December 3, 2026, its remote session list could return only the sessions with activity since a given time. The request orders by `updated_at` and sets a lower time bound, using either `updated_at.gte` or `updated_at.gt`:

```
order_by=updated_at&updated_at.gt=<time of the last poll>
```

The display stores the time of each poll and passes it as the bound in the next request. What comes back is the set of sessions active since that time, so the local comparison can be deleted.